**Claude Code 2.1.336: memory use improvements**

Claude Code 2.1.336, dated December 3, 2026, improved memory use in several situations. The release listed these:

- terminal sessions that were resumed
- sessions with many MCP (Model Context Protocol) servers
- sessions with Remote Control turned on
- longer `claude -p` sessions and longer Agent SDK sessions
- conversations that had been compacted
- the `/usage` command

Running `claude --version` shows whether an installation is at this version.